Someone building an itinerary planner for museum visits is writing filters in a monitoring tool for Claude traces. He has been guessing names from a handful of samples, and he can't tell which entries sit inside which or what details each one carries.

Claude Platform publishes an OpenTelemetry span reference for this purpose. A span is one unit of work within a trace, and attributes are the named values attached to it. The reference defines three things: the span names, the parents and children of each span, and each span's attributes. With it he can look up a span's exact name for a filter, see where the span nests in the trace, and check its attributes.

The URL ends in `.md` and returns Markdown, so it can be fetched from a terminal:

```bash
curl https://platform.claude.com/docs/en/api/opentelemetry/spans.md
```